**Q: I've done plenty of Win32 work, but this one puzzles me. In my Zoom Meeting SDK Custom UI app, I reposition the video tiles when the user drags the window bigger, yet the rendered area no longer fits the window. What else is needed?**

Resize the video container as well as repositioning the elements. According to the Windows Custom UI example in the partner-built Zoom plugin (anthropics/knowledge-work-plugins), you must call `Resize()` on the `ICustomizedVideoContainer` whenever the window resizes, or the D3D surface won't match the window. The example's `LayoutVideoElements()` function, meant to run in response to `onLayoutNotification` and `WM_SIZE`, does this before it positions any element.

```cpp
RECT clientRect;
::GetClientRect(hMyWindow, &clientRect);
pVideoContainer->Resize(clientRect);
```